A veterinary clinic network runs two C# services that call the Claude API. The appointment-notes service uses the Anthropic C# SDK, while an older reminder service sends raw HTTP requests. The developer wants Claude's work to appear inside the clinic's own OpenTelemetry traces, where a span is the record of one operation.

Each service needs a different technique. In the SDK service, make the call inside one of the application's own spans, and add the source name to the tracer provider with `AddSource`, next to `com.anthropic.sdk.csharp*`:

```csharp
var source = new ActivitySource("MyService");
using (source.StartActivity("draft_notes"))
{
    var message = await client.Messages.Create(parameters);
}
```

In the service without the SDK (raw HTTP or another client), inject the active span's trace context into the request headers:

```csharp
new TraceContextPropagator().Inject(new PropagationContext(Activity.Current?.Context ?? default, Baggage.Current), request, (carrier, key, value) => carrier.Headers.Add(key, value));
```